**`--self-test` in the drop-block probe: test key only**

The `--self-test` option of `drop_block_probe.py` runs a deliberately broken conversation against the first-party Claude API to prove the enforced path of the preserved-thinking check, which matches replayed `thinking` blocks to their history. It mints a thinking block, replays it unchanged, then replays it with the first user message edited. Use a test key, and never run it against production traffic.

```text
python3 shared/preserved-thinking-migration/drop_block_probe.py --self-test --model <the target model id> --yes --mode error
```

With `--mode error`, the expected result of the edited replay is the 400.